Repeated failures to fetch a federation issuer's signing keys cause Anthropic's JWKS poller to pause polling for that issuer in the Claude API (beta). After the upstream endpoint is repaired, a POST to the issuer update endpoint with the body below turns polling back on. For an issuer backing a rule whose scope is anything besides `workspace:developer` or `workspace:inference`, this step may require a Console session. The timestamp that signals the pause is `jwks_polling_disabled_at`.

```json
{ "jwks_polling_disabled": false }
```